An event-planning tool on Claude Opus 4.8 learns mid-chat that the venue has rearranged its tables. The backend has the new layout as a picture, and the developer wants to pass it along through the same operator channel the app uses for other updates.

That channel is the Claude API's mid-conversation system message, a `role: "system"` entry appended to `messages[]`, and its content is text-only. The picture cannot go inside it, so the backend states the change in words:

```json
"messages": [
  ...history,
  {"role": "user", "content": "Where should the band set up?"},
  {"role": "system", "content": "Layout update: twelve round tables, dance floor moved to the east wall."}
]
```

Because the message comes after the history, the cached prefix stays intact. Claude Opus 4.8 supports these messages without a beta header, provided the platform does too. They are not available on Claude Sonnet 5.